**Is end-customer ZDR always a workspace setting?**

*I assumed zero data retention (ZDR) for our customers' Claude traffic is scoped to a workspace everywhere. True on the clouds too?*

No, the unit that ZDR covers changes with the platform:

| Platform | Scope of ZDR |
| --- | --- |
| Claude Platform | A workspace |
| Claude Platform on AWS | A workspace |
| Claude Models on Google Cloud (Anthropic managed) | A workspace |
| Amazon Bedrock | A whole AWS account |
| Claude Models on Google Cloud (Google managed) | Can cover a whole Google Cloud project |
| Microsoft Foundry | Can cover a whole subscription |

Your assumption holds for the first three rows only. On Amazon Bedrock, you set ZDR up separately for each AWS account that serves your end customers.